**Zoom Video SDK, iOS, binary errors at build or at runtime. What to check?**

The Zoom plugin's iOS troubleshooting guide, in `partner-built/zoom-plugin` of Anthropic's knowledge-work-plugins GitHub repository, gives two checks for build or runtime binary issues. First, confirm that the framework's embedding and signing are set up correctly in your project. Second, reconcile the architecture slices, which are the per-architecture builds contained in the binary, with what your project needs, and do the same for the deployment target requirements. The guide groups build-time and runtime binary failures under one heading, so the same two checks apply whichever stage the error appears at.